Archive extraction separates the SDK workers for self-hosted Claude Managed Agents (beta) in what they ask of a host. In Python and Go, the standard library does the extracting, so nothing extra has to be installed beyond the `/bin/bash` that every worker needs. A host lacking `unzip` or `tar` on its `PATH`, or running a Node.js version older than 22, does not meet the requirements of the TypeScript SDK worker.